Grades from testing a Claude-based résumé-feedback tool were printed to the terminal and copied into a chat thread. Full conversations were saved to disk, but the report has no data for the run.

The claude-api skill's report builder gets its numbers from `results.jsonl`. Every variant, meaning every tested version of the app, needs this file in its directory, and `baseline` is no exception. It holds per-case scores, perf (performance measures such as `latency_s` and `usage`) and tags. Without it the builder has no data for that variant.

The runner, the script that executes the test cases, should write one JSON object per case, including `prompt_id`, `prompt`, `tags`, `stop_reason`, `status`, `grade` and the `model` taken from the response. Attempts that failed before producing a scorable output go in the `errors.jsonl` sidecar and never in `results.jsonl`.